The first sign-in of the day succeeds for a climbing gym's route-description bot, and later attempts with the same identity token fail. Its developer wants to see why the Claude API rejected them.

For Workload Identity Federation, where a JWT from an identity provider is exchanged for a short-lived Anthropic token, the Claude Console's authentication history page (`platform.claude.com/keys/workload-identity?tab=history`) shows the reason. Here it reads `jti_reused`. That means a JWT with a `jti` claim was presented again after it had already been exchanged, and such tokens are single-use by default. The developer has three suspects to check. A retry loop that resends a cached JWT is the usual cause. An Anthropic SDK refresh that rereads a token file nobody has rotated fails the same way. So does a restarted process that presents a token it exchanged earlier.